**Grid rows in an html-plan `doc-machine`**

Rows of the form `| a | b | . |` place the states of a `doc-machine`, the html-plan block that draws a lifecycle diagram. They work like ASCII art. The main path belongs on the top row and the ways out belong below it. Without such a grid the layout is automatic, and labels overlap once arrows cross.

```
| scheduled | sending | sent |
| cancelled | failed | . |
```